Order matters when you plan a bucket swap or removal for a workspace with customer-owned Amazon S3 storage in the Enterprise Frontier Safeguards (EFS) beta. Making the storage change too early carries a specific risk: Anthropic may never read the response file you provide. Responding isn't sufficient by itself, because you also have to wait for closure. Hold off on the change until you've answered, and seen closed, all of the workspace's open Safety Cases.